**We use Claude Code through Google Cloud's Agent Platform. Can one Opus or Sonnet model use a different region from the rest?**

Yes. Each `VERTEX_REGION_CLAUDE_*` environment variable overrides the region for a single model. For Opus and Sonnet, the version comes first and the family name last:

```text
VERTEX_REGION_CLAUDE_3_5_SONNET
VERTEX_REGION_CLAUDE_3_7_SONNET
VERTEX_REGION_CLAUDE_4_0_OPUS
VERTEX_REGION_CLAUDE_4_0_SONNET
VERTEX_REGION_CLAUDE_4_1_OPUS
VERTEX_REGION_CLAUDE_4_5_OPUS
VERTEX_REGION_CLAUDE_4_5_SONNET
VERTEX_REGION_CLAUDE_4_6_OPUS
VERTEX_REGION_CLAUDE_4_6_SONNET
VERTEX_REGION_CLAUDE_4_7_OPUS
VERTEX_REGION_CLAUDE_4_8_OPUS
VERTEX_REGION_CLAUDE_5_OPUS
VERTEX_REGION_CLAUDE_5_SONNET
VERTEX_REGION_CLAUDE_5_5_OPUS
VERTEX_REGION_CLAUDE_5_5_SONNET
VERTEX_REGION_CLAUDE_5_6_OPUS
VERTEX_REGION_CLAUDE_5_6_SONNET
```

Watch the version segment: Claude Opus 4 and Claude Sonnet 4 use `4_0`, while Claude Opus 5 and Claude Sonnet 5 use plain `5`. The 5.5 Opus variable was added in v2.1.280, the 5.5 Sonnet one in v2.1.284, and both 5.6 variables in v2.1.354.